**Q: How should I write an IPv6 address with a port in Claude Code's sandbox network domain list? All the colons make it look ambiguous.**

Put the address in square brackets and the port after them:

```
[::1]:443
```

Claude Code 2.1.229 (August 12, 2026) made IPv6 literals in sandbox network domain lists bracketed in this way. The release also settled how ambiguous spellings are treated: they are enforced fail-closed, so the ambiguity is resolved on the restrictive side, and `/doctor` flags them. If an IPv6 entry isn't behaving as you expect, run `/doctor` to see whether it was flagged, then rewrite it in the bracketed form.